`agent.custom_tool_use` is the event that reports a custom tool call in Claude Managed Agents (beta). When a subagent makes the call, the event is cross-posted to the primary thread, the session-level event stream, and your client can act on the call's outcome as soon as it arrives. Holding off until `session.status_idle` isn't required. A session becomes `idle` only once no thread is `running`, so that status event can come long after the subagent's call.